Two things accompany a request from a newly built MCP tunnel integration on the Claude API. The first is the credential: a WIF token whose scope includes `workspace:manage_tunnels`. The second is the beta header, `anthropic-beta: mcp-tunnels-2026-06-22`. Requests carrying both go to `/v1/tunnels`, the path Anthropic directs new integrations to in place of the deprecated Admin API Get Tunnel endpoint, which will be removed after a migration window.